# Design note: type-specific parsing for Compliance API activities

A service that loads records from Anthropic's Compliance API activity feed (GET `/v1/compliance/activities`) should branch on activity type, because several fields change shape or allowed values with context. This note sets three parsing rules for a Python loader.

**Geo values depend on the setting.** Inside the `updates` entries of `org_data_residency_updated`, `previous_value` and `current_value` are strings whose format follows the entry's `type`. For `allowed_inference_geos` the string is either a comma-separated list of geo codes such as 'global,us' or the literal 'unrestricted'. For `default_inference_geo` it is one geo code.

```python
def parse_geo_value(setting, value):
    if value is None or value == "unrestricted":
        return value
    if setting == "allowed_inference_geos":
        return value.split(",")
    return value
```

**Export scope is validated per type.** The breadth field `scope` lists `"member_own_data"`, `"organization"` and `"unspecified"` on `org_data_export_started`. On `org_data_export_completed` and `org_data_export_accessed` the list is shorter, with `"organization"` left out. A stored enum shared by the three types has to include all three values, and the field can also be null or missing.

**Directory resyncs are keyed by run.** `org_directory_resync_started` (an asynchronous start), `org_directory_resync_completed` (success) and `org_directory_resync_failed` each hold a `resync_uuid` string, the UUID of the run, which serves as the join key. The run's row takes its targets from `sync_destinations`, an optional string array on the started activity that names destinations such as accounts and rbac.